**Where `2026-10-21` and `managed-agents-2026-04-01` go when listing work items**

The values `2026-10-21` and `managed-agents-2026-04-01` appear in Anthropic's example requests for listing an environment's work items, whether the call goes to the Claude API, Claude Platform on AWS or Claude Models on Google Cloud (Anthropic managed). The first belongs in the `anthropic-version` header and the second in the `anthropic-beta` header. Both headers are optional on the beta List Work Items endpoint, `GET /v1/environments/{environment_id}/work`.

```
anthropic-version: 2026-10-21
anthropic-beta: managed-agents-2026-04-01
```